CodeRabbit expanded its Vercel plan through Claude Marketplace, while Power Digital and ThoughtSpot expanded their Snowflake capacity using their existing Anthropic commitment. These expansions were reported in an article dated Sep 23, 2026 on Anthropic's Claude enterprise announcements page, titled "How CodeRabbit, Power Digital, and ThoughtSpot scale with Snowflake and Vercel on Claude Marketplace".